# Migration note: adopting message threads in an app that redeems fallback credit

An application on the Claude API that moves to message threads has to revisit its fallback credit logic. Fallback credit, in beta, returns a token on a refusal, and a retry on another model redeems it to avoid a second caching charge.

## What changes

Without threads, a token is stateless. The API stores nothing about it, and any number of retries may redeem it. A refusal in a message thread returns a token good for 1 use, and three habits must go:

- **Retrying in place.** A continue request can't redeem the token. The retry either creates a thread or uses no thread.
- **Sending only the newest turn.** The retry carries the entire conversation, together with the `system` and `tools` in effect.
- **Trusting the token after a failure.** A timeout or similar failure can spend it with no notice.

## What stays

The lifetime remains 5 minutes from the refusal, after which a retry meets a 400 error or `expired`. No endpoint reads or revokes a token, so the app can't query whether one was spent, and token counting refuses the `fallback_credit_token` field.

The token still belongs to the organization and workspace that were refused, as it does on Microsoft Foundry. (Amazon Bedrock and Claude Models on Google Cloud (Google managed) bind it to the caller identity and the issuing platform.) A retry from elsewhere fails with a 400 error or `wrong_organization`, `wrong_workspace` or `wrong_platform`, and must be sent from the refusal's origin.

When redemption is unavailable, `strict` mode returns a 529 error and `best_effort` mode serves the retry at the normal price. The reason `temporarily_unavailable` means that the token went unchecked, and the remedy is to resend the same request inside the 5 minutes.